WeInc, the website connector for Claude, can add an online booking section to a site. The section carries the site's services and opening hours so that customers can book online. Each time a booking is made, the owner receives an email about it, while the visitor who booked gets a confirmation and a reminder. The booking section does not take any payment.